**The Claude Code analytics dashboard**

The analytics dashboard for Claude Code has different contents and a different address depending on how an organization connects to Claude. On Teams and Enterprise plans it is at claude.ai/analytics, and it shows adoption and contribution metrics along with a leaderboard. For Claude Console, the dashboard is at platform.claude.com/claude-code, where it presents per-user usage and spend metrics.